While porting an interactive fiction game to Claude Mythos 5.1, a developer rewrites a pinned story-state document near the start of the transcript on each turn. He assumes that the API will quietly ignore any earlier reasoning that no longer fits, so he writes no handling for failed requests.

The assumption is wrong. Under preserved thinking, the Claude API checks each replayed `thinking` block against the system prompt, tools and messages that came before it. There are two possible outcomes for a mismatch: `error`, which fails the request, and `drop_block`, which discards the mismatched reasoning. When the check is enforced, the default is a 400 error. Dropping happens only if the application opts in to `drop_block`. Until he either stops rewriting the earlier document or deliberately chooses dropping, his game should expect a 400 once it replays thinking from after the edit.